Grades for a fleet-maintenance assistant come back from an outside grading service as API responses, and none of them ever land in a run folder. The developer assumes that the hillclimb eval report from the Claude Platform tooling is out of reach, since there are no files for it to scan.

The renderer, the part that produces `report.html`, has no opinion about where data originated. It takes a state, a dict following the hillclimb state schema (v2), so the service's responses can be assembled into that dict in memory and passed in:

```
render.render(state)
```

Conformance to the schema is the one condition. Three top-level fields are required: `metrics` (what each example is graded on), `variants` (baseline first) and `examples` (every row in the eval set). Optional fields appear in the report when present and stay hidden when absent.